**Will adding an `autoMode` rule wipe out the built-in ones?**

*I want Claude Code's auto mode to hold back on `terraform apply` unless I explicitly ask. If I add one rule, do the classifier's built-in rules stay?*

To be sure they stay, include the literal string `"$defaults"` in every `autoMode` array you set. Leave it out and your rules can replace the built-in ones instead of adding to them.

For your case, put this in user or managed settings:

```json
{
  "autoMode": {
    "soft_deny": ["$defaults", "Never run terraform apply"]
  }
}
```

The built-in `soft_deny` rules remain, and the new rule against `terraform apply` joins them. An explicit request from you can still override that rule.